Filling in a beta field leaves the request without its beta header in the Claude API's Rust SDK, which is in beta. Calling `.fallbacks(BetaFallbacksParam::Default)` for server-side refusal fallbacks, for instance, sets the field and nothing more. The header has to be requested by name on the same params, and the method for that is `add_beta()`.

```rust
use anthropic::types::beta::messages::BetaFallbacksParam;

// params is the beta MessageCreateParams
let params = params
    .fallbacks(BetaFallbacksParam::Default) // the field only
    .add_beta("server-side-fallback-2026-07-01"); // the header
```